**The IRSA token is for AWS only**

IRSA (IAM roles for service accounts) gives an EKS pod a default token whose audience is `sts.amazonaws.com`. That token serves AWS API calls and must not be reused for the Claude API's Workload Identity Federation exchange. Project a dedicated service-account token instead:

```yaml
- serviceAccountToken:
    audience: https://api.anthropic.com
    expirationSeconds: 600
    path: token
```

On the EKS side, the most common cause of a failed exchange is a token whose `aud` claim does not match the federation rule.